"We reject that message if it arrives too soon, so we're fine," says Daniel, who wrote his company's file-sync protocol. His colleague points out that the server decompresses the payload first and checks the connection's state afterward.

The colleague has found what the early reachability audit calls **parse before state check**. That audit is stage 2 of the attack-surface-analysis skill in the Claude Security plugin for Claude Code. The gap exists when a state guard is present but the message body is parsed, decompressed, or verified before the guard runs.

Rejecting the message later does not help, because everything the parser touches is early-reachable: it runs before the protocol transition that should have gated it, even though the message is eventually rejected. The smallest fix the audit would name for Daniel is to check state before parsing.